**Computer use and browser use tools under the inline tools beta**

The computer use and browser use tools can't be defined by value in a mid-conversation system message while the Claude Messages API feature enabled by `inline-tools-2026-09-15` is in beta. Wrapping either one in a `tool_definition` returns a 400 error that states the restriction. The supported route is to declare the tool in `tools` and add it by reference, using a `tool_addition` block whose `tool` field names the declared tool in this shape:

```json
{"type": "tool_reference", "name": "..."}
```